Halfway down the Claude Console sidebar, the developer of a plant-disease identification app spots the words **Account managed by AWS**. She had blocked out the morning to protect the app's Claude data with an encryption key held in her company's own AWS account, and she wonders whether the label changes anything.

It does. The feature she wants is customer-managed encryption keys (CMEK), and that label tells her which procedure to use. The standard AWS KMS procedure, in which a key policy grants access to Anthropic's published IAM role and the key is then added in Claude, does not apply to an organization showing this label. Her organization follows the separate setup called "Set up CMEK on Claude Platform on AWS". The sidebar is worth checking first, before any key policy is written or any key is created.